**Our Claude agent's sessions are fairly short. Should context editing and compaction be on by default anyway?**

Not automatically: these levers pay only when a session is long enough to need them. Anthropic measured three on an earlier model without preserved thinking: context editing (clearing stale tool results), compaction, and a prune that shortened large search results in the agent's own code.

On a 20-issue triage run they saved little or nothing, and context editing added 73% to the cost. On a longer run with 2.6 times the tokens, compaction saved 32%, pruning saved 39%, and context editing changed nothing.

The prune must not be used on models with preserved thinking, such as Claude Opus 5.5, where editing earlier turns can cause a 400 error.